Up a ladder with one free hand, a heating technician cannot scroll through long answers. The field-service app notices when the phone goes into its hands-free mount, and the developer wants Claude's troubleshooting replies to shrink from that point in the chat.

This is a mode switch, one of the two typical uses of a mid-conversation system message in the Claude API. The other is injected state. In the TypeScript SDK, the operator instruction sits right after the latest user message as the last entry in `messages`:

```typescript
const response = await client.messages.create({
  model: MODEL_ID, // must support mid-conversation system messages
  max_tokens: 16000,
  messages: [
    ...history,
    { role: "user", content: userMessage },
    { role: "system", content: "Terse mode enabled - keep responses under 40 words." },
  ],
});
```

The feature is gated by model. When the request's `model` lacks support for mid-conversation system messages, the API returns a 400.